The Wix plugin for Claude takes care of three development chores automatically: extension registration, TypeScript validation and build checks. Some steps can still require a person. The plugin surfaces any such manual steps at the end of each task, and the example given in its Claude marketplace listing is enabling capabilities in the Wix dashboard.